# Lecture Notes: Counting Words In and Tokens Out on Claude Sonnet 5

Writers measure text in words, while Claude models measure it in tokens, the units that a tokenizer cuts text into. Converting between the two requires knowing which tokenizer is meant.

**Input side.** Claude Sonnet 5 has a 1M-token context window. It takes text and images as input and produces text alone, and its training data and reliable knowledge both end in January 2026. On the current tokenizer, which arrived with Claude Opus 4.7, 1M tokens hold roughly 555k words or 2.5M Unicode characters. Models from before Claude Opus 4.7 fit about 750k words into the same count. A 600k-word collection of novels thus falls under the older figure and over the current one. A further rule of thumb puts 200k tokens at roughly 150k words, a ratio that matches the 750k figure.

**Output side.** The ceiling depends on the API that carries the request.

- On the synchronous Messages API, Claude Sonnet 5 writes at most 128K tokens.
- On the Message Batches API, it can write up to 300k tokens when the request carries the `output-300k-2026-03-24` beta header. The higher limit is a beta feature and needs both the batch route and the header.

Batching also changes the bill, since the Batch API discounts Claude Sonnet 5's input and output by 50%.

**Which other models share the 300k option?** From the Opus family: Claude Opus 5.5, 5, 4.8, 4.7, and 4.6. From the Sonnet family: Claude Sonnet 5.5 and 4.6. From the Haiku family: Claude Haiku 5.5. Claude Sonnet 5.6, Opus 5.6, and Fable 5.2 do not appear in that list.